**Reference table: the tools of FactSet AI-Ready Data for Claude**

The Claude marketplace listing for FactSet AI-Ready Data names 24 tools in one list, and all of them carry the "FactSet_" prefix. The table below sorts 18 of those names into three study groups. The grouping is a memory aid based on the words in the names and is not a classification made by the listing.

| Study group | Count | Tool names |
|---|---|---|
| Screeners and funds | 3 | FactSet_CompanyScreener, FactSet_FundsScreener, FactSet_FundsETF |
| Deals, private markets, debt, ownership and governance | 6 | FactSet_MergersAcquisitions, FactSet_PrivateEquityVC, FactSet_PrivateCompany, FactSet_DebtCapitalStructure, FactSet_Ownership, FactSet_CorporateActivismGovernance |
| Reference, events and other names | 9 | FactSet_EntityReference, FactSet_People, FactSet_CalendarEvents, FactSet_SupplyChain, FactSet_GeoRev, FactSet_RBICS, FactSet_QFL, FactSet_TermsConditions, FactSet_UnstructuredContent |

The first row is the smallest. Exactly two tools have "Screener" in their names, FactSet_CompanyScreener and FactSet_FundsScreener, and the second of these shares the word "Funds" with FactSet_FundsETF.

In the middle row, two names begin with "Private" after the prefix: FactSet_PrivateEquityVC and FactSet_PrivateCompany. They are separate entries and should not be confused with each other.

The last row is the largest and the most mixed. It holds the names that consist only of capital letters after the prefix, FactSet_RBICS and FactSet_QFL, along with the shortened form FactSet_GeoRev. The six tools left out of the table, among them FactSet_GlobalPrices and FactSet_Fundamentals, bring the total to 24.